New hires on Samuel's mobile team get a wiki page titled "How to set up Claude Code like the rest of us." It has eleven steps, people skip some of them, and no two machines end up alike.

Claude Code lets the repository carry the setup. Samuel saves the team's shared settings at `.claude/settings.json` at the top of the repository and commits the file. Everyone who clones it gets the same permissions, hooks and plugin marketplace. A first version could be this small:

```json
{
  "permissions": {
    "allow": ["Bash(npm run *)"],
    "ask": ["Bash(git push *)"]
  }
}
```

One step stays with each person. Allow rules and `extraKnownMarketplaces` entries, which register a plugin marketplace, take effect only after that person trusts the folder itself. Deny and ask rules apply in every session, trusted or not.